Under-thinking is a risk when a moderately complex task is given to Claude Opus 4.8 at `low` effort. The cause is how strictly this model honors the effort parameter, its control for intelligence versus tokens spent, particularly at the low end. At both `medium` and `low` it scopes itself to the request as stated, a behavior that is good for cost and latency.